A lobby kiosk at a concert hall should answer questions about showtimes. The hall's remote tool server also offers seat holds, refunds and price changes, and the developer would like everything switched off except the tools named one by one.

This is allowlist mode in the MCP connector, the Claude API beta (`mcp-client-2025-11-20`) through which Claude calls tools on a remote MCP server. The `mcp_toolset` entry in `tools` accepts two optional fields. `default_config` sets defaults for all of the server's tools, and `{"enabled": false}` makes disabled the default. `configs` holds per-tool overrides keyed by tool name, which is where the wanted tools are turned back on.

```python
tools=[{
    "type": "mcp_toolset",
    "mcp_server_name": "box-office",
    "default_config": {"enabled": False},
    "configs": {"list_showtimes": {"enabled": True}},
}],
```

This Python value goes to `client.beta.messages.create(...)`, alongside an `mcp_servers` entry whose `name` is `box-office`.